The core workflow of a Zoom Meeting SDK for Linux application is a four-step sequence in the Linux guide of the Zoom plugin for Claude:

1. InitSDK
2. AuthSDK, which uses a JWT
3. JoinMeeting
4. Raw Data Subscribe

Two of the steps have a callback attached in the guide's diagram. AuthSDK is signalled by the OnAuthComplete callback, and JoinMeeting is signalled by the onInMeeting callback.